**Running the commerce-agents shopping agent on the Messages API**

A business that wants to run the customer-facing shopping agent from anthropics/commerce-agents on the Messages API needs a loop that carries out each conversational turn. Four example APIs in the repository act as hosts around such a loop (see `examples/demo_common/storefront.py`). The loop is the `ShoppingAgent` class, whose constructor and `stream_turn` and `update_memory` methods are defined in `orchestrator.py`. That module belongs to the package `shopping_agent_runtime`, found in the directory `shopping-agent/runtime-messages-api`.